**Subagents: when to choose them**

Subagents in Claude Code and the Claude Agent SDK are workers that a lead agent directs. They are the right choice over a single agent or a dynamic workflow (a JavaScript script that orchestrates agents in code) when a task needs a few specialized workers, such as a researcher and a reviewer, and the lead agent should adapt the plan as results come in.